**Q: Can the Spend Limits API show what each Claude Enterprise member spent between two dates, or is that a different API?**

Date ranges belong to the cost endpoint of the Usage and Cost Analytics API. It reports your organization's spend across a range you choose and can group the result by member. The Spend Limits API answers the follow-up question of which cap applies to a given person.

Use them in that order. Query the cost endpoint first to decide which members deserve attention, then call `GET /v1/organizations/spend_limits/effective` to read the limit that applies to each of them. The Spend Limits API is available to Claude Enterprise organizations only, not to Claude Platform (Claude Console) organizations, and it needs an Enterprise Admin API key.